`createMeeting` and `getUsers` are the two convenience methods on the example `ZoomAPIClient`, the per-customer API class in the Zoom plugin's Marketplace Publishing & ISV Guide. The first sends `POST /users/{userId}/meetings` with the meeting data, and the second sends `GET /users` to list users. In the guide's usage example, the user ID passed to `createMeeting` is `me`.

```javascript
async createMeeting(userId, meetingData) {
  return this.request('POST', `/users/${userId}/meetings`, meetingData);
}

async getUsers() {
  return this.request('GET', '/users');
}
```